Seeing "Blocked: can't read hook input" from the Claude Code `db-reader` subagent means `jq` failed to read the hook's JSON, held in `INPUT`, so the call was stopped with exit code 2. Input that parses but has no command is handled the other way: the `// ""` fallback yields an empty string and the call is not blocked.

```bash
COMMAND=$(echo "$INPUT" | jq -er '.tool_input.command // ""') || { echo "Blocked: can't read hook input" >&2; exit 2; }
if [ -z "$COMMAND" ]; then
  exit 0
fi
```

Both paths are in `validate-readonly-query.sh`, the subagent's `PreToolUse` script.